**Does the wrapper need a version argument?**

Kenji is building a thin HTTP wrapper for his platform team's tooling. While adding a function that switches off an organization's API key, he has to decide whether the version header should be a mandatory argument or something callers can skip.

For the Claude API's Disable API Key endpoint, a beta organization endpoint called with `POST /v1/organizations/api_keys/{api_key_id}/disable`, the `anthropic-version` header is an optional string. Kenji can therefore make it an optional argument and attach the header only when a caller supplies a value. A request that includes it looks like this:

```bash
curl https://api.anthropic.com/v1/organizations/api_keys/$API_KEY_ID/disable \
    -X POST \
    -H 'Content-Length: 0' \
    -H 'anthropic-version: 2026-10-21' \
    -H "Authorization: Bearer $ANTHROPIC_API_KEY"
```

The key's ID, `api_key_id`, goes in the path, and the call turns that key off until it is enabled again.